# Recipe: an allowlist on top of a pinned MCP tool list (Python)

An `mcp_toolset` is the entry in a Messages API request's `tools` array that configures one MCP server's tools. With the MCP connector (beta), it can hold a fixed copy of the server's list and still filter that list. Pinning needs `mcp-client-2026-09-15` or `mcp-client-2026-11-21`, whichever single header your platform accepts.

The Python SDK needs two calls: one to fetch the list, and one that uses it.

```python
import anthropic

client = anthropic.Anthropic()
mcp_servers = [{
    "type": "url",
    "url": "https://example-server.modelcontextprotocol.io/sse",
    "name": "example-mcp",
    "authorization_token": "YOUR_TOKEN",
}]
messages = [{"role": "user", "content": "What tools do you have available?"}]

first = client.beta.messages.create(
    model="claude-opus-5-6",
    max_tokens=1024,
    betas=["mcp-client-2026-09-15"],
    mcp_servers=mcp_servers,
    tools=[{"type": "mcp_toolset", "mcp_server_name": "example-mcp"}],
    messages=messages,
)
listing = next(block for block in first.content if block.type == "mcp_tool_listing")

second = client.beta.messages.create(
    model="claude-opus-5-6",
    max_tokens=1024,
    betas=["mcp-client-2026-09-15"],
    mcp_servers=mcp_servers,
    tools=[{
        "type": "mcp_toolset",
        "mcp_server_name": "example-mcp",
        "default_config": {"enabled": False},
        "configs": {"echo": {"enabled": True}},
        "tools": [
            {
                "name": tool.name,
                "description": tool.description,
                "input_schema": tool.input_schema,
            }
            for tool in listing.tools
        ],
    }],
    messages=messages,
)
```

The first toolset has no `tools` field, so the API asks the server and reports the answer in an `mcp_tool_listing` block.

In the second call, the copied entries become the toolset's complete set of tools, and `default_config` and `configs` are applied to them. Here that leaves only `echo` enabled. The API doesn't ask the server for its tools, so `second.content` contains no `mcp_tool_listing` block.

Each copied entry needs three things: the `name` exactly as the server lists it, with no server name attached, the `description`, and the `input_schema`.